**Q: I just became Facilitator of an MCP interest group. What am I on the hook for?**

Facilitator is the interest group name for a Lead, and the Model Context Protocol (MCP) project gives every Lead and Facilitator the same six duties:

- Schedule regular meetings and run them.
- Set agendas together with participants and publish them ahead of time.
- See that meeting notes get published.
- Keep the charter and the group's other documentation up to date.
- Maintain the member list and access list in the access repository, github.com/modelcontextprotocol/access.
- Recruit and retain a broad membership that spans organizations and perspectives.

Working group Leads carry further duties on top of these, such as triaging Specification Enhancement Proposals (SEPs) in their group's scope.